**The `Message` object: `type` and `id`**

`Message` is the object that the Claude Messages API returns from a create-message request, `POST /v1/messages`. Two of its fields identify it. The `type` field states the object type, and for Messages its value is always `"message"`. The `id` field is a string that uniquely identifies the object. The format and the length of these IDs may change over time, so code that stores or compares them should not depend on a particular pattern or a fixed number of characters.